A consultant is helping a small accounting firm move to the Enterprise Admin Console. Nobody can find the original profile, but the office laptops still have working Claude Desktop settings pushed by MDM.

Claude Desktop's in-app configuration window can export the configuration as JSON, which the console reads. The menu item depends on the device:

* On the workstation where the configuration was built: **Export > JSON config**.
* On a device that an MDM profile or registry policy configures: **Export > JSON config (redacted)**, which requires Claude Desktop 4.23118.0 or later.

She uses the redacted export on an office laptop. That file masks the values of API key, token, and header settings. Other secrets may remain, so she checks its URLs, arguments, and text fields before uploading or sharing it.